# A Company's Timeline in the initiating-coverage Report Template

The equity research initiation report template in Anthropic's anthropics/financial-services repository (initiating-coverage skill, equity-research plugin) treats each stretch of a company's life in a specific place.

**Founding.** Company History begins with the founding story: who, when, why and the initial vision.

**Founding to recent years.** Milestones are listed by year:

```
[Year]: [Founding event, initial funding]
[Year]: [Product launch, key milestone]
[Year]: [Major partnership, funding round]
[Year]: [Geographic expansion, new product]
[Year]: [Recent achievement]
```

A major turning point or pivot is described next, if applicable.

**The past 3-5 years.** The Income Statement Highlights table covers this window. Its sample columns run 2021, 2022, 2023, 2024 and LTM (last twelve months). The rows, in $M, are Revenue, Gross Profit, EBITDA, Net Income and FCF (free cash flow). Revenue carries a growth % line, while Gross Profit, EBITDA and Net Income carry margin % lines. Charts show financial performance as well. Revenue growth is a line chart with growth % labels and milestone annotations. Gross margin is a line chart annotated with drivers such as scale, pricing and mix. Operating margin is a waterfall from gross margin to operating margin or an EBITDA margin line. Free cash flow combines FCF bars with a line for FCF margin %.

**Today.** The last part of Company History describes current position, recent developments and current strategy.

**The next 1-2 years.** Growth Outlook (pages 20-22) lists short-term growth drivers.

**3-5 years ahead.** Medium-term drivers are listed separately. Each major driver is examined under Current State, Opportunity, Timeline & Milestones, and Risks & Challenges.